Tomás copied a snippet from a plugin entry into his Claude Code settings, expecting it to clone his team's catalog repository. The type name was `url`, and that name means something different in each place.

As a marketplace source, which tells Claude Code where to fetch `marketplace.json`, `url` is a direct link to that file, with the fields `url`, `headers`, and `headersHelper` (the last requires Claude Code v2.1.238 or later). As a plugin source, which says where one plugin comes from, `url` is a git repository to clone, with `url`, `ref`, and `sha`.

To clone a marketplace repository, Tomás needs the type `git`, whose fields are `url`, `ref`, `path`, and `sparsePaths`:

```json
{
  "source": "git",
  "url": "https://git.example.com/team/plugins.git",
  "ref": "main"
}
```

The `git` type exists only as a marketplace source. There is no `git` plugin source.